Showing a tool call in progress and executing that tool are separate jobs in a PHP application that streams from the Claude API, and the Anthropic PHP SDK serves them differently. For display, take the raw pieces as they arrive by reading `$event->delta->partialJSON` whenever the event's delta is an `InputJSONDelta`. For execution, wait for the finished message and use its parsed tool input, checking it first, since input that was not valid JSON arrives empty. The finished message is produced by `Anthropic\Lib\Streaming\MessageAccumulator`.